**A launcher that takes over the input**

An internal tools developer writes a small launcher that sets up a project and then starts `claude` for whoever runs it. On a colleague's machine it prints `Claude Code can't read the keyboard here`.

Running `claude` without `-p` starts an interactive session, and an interactive session needs a terminal to read keystrokes from. The message means standard input isn't a terminal: something piped or redirected it, or the program that launched `claude` supplied its own input stream, as this launcher does. Windows shows the message in this situation. On macOS and Linux, Claude Code reads from `/dev/tty` and shows it only when that can't be opened.

To work interactively, the colleague runs `claude` directly in a terminal with its input neither piped nor redirected. If the launcher only needs a reply, it should add `-p` and supply a prompt.